# Message to a new operator: "clean slate" is the wrong instinct for tunnel setup

You suggested wiping state and rerunning setup whenever our Claude Enterprise MCP tunnel misbehaves. Please don't, for these reasons.

Running setup again is a repair, as is revoking a certificate authority (CA). We do either one only when a documented step or fix points to it. Work on the tunnel's page goes through an Owner or Primary Owner, who opens it from Organization settings > Tunnels in claude.ai (https://claude.ai/admin-settings/tunnels).

Wiping is the riskier half of the idea. On Docker Compose, `data/` can hold a CA that is already on the tunnel, and setup keeps a CA that it finds there. The `mcp-tunnel` Secret plays that part on Helm and Argo CD. Both stay in place during a rerun.

When a fix does call for setup on Docker Compose, settle two things first:

- **The host.** Use the first host only. An added host gets its certificate by copying it from the first host, unless it uses your own server certificate. Setup there can add a second CA and replace the host's certificate.
- **The token.** If setup needs one, such as to add its CA to the tunnel, and no valid one exists, follow the procedure for running setup with a new token.

With a setup token in hand, run this from the deployment directory and paste the token when asked:

```bash
(
  printf 'Setup token: '; read -rs API_TOKEN; echo
  export API_TOKEN
  docker compose run --rm -T -e API_TOKEN setup </dev/null
)
```

The CA and the proxy's server certificate land in `data/`. Look for `init completed successfully` at the end of the log. On a research preview tunnel, all of this requires release 3.0.0 or later.